# Comparing two exports of the same month

An engineer exported November 2026 from the Usage and Cost Analytics API twice, a few weeks apart, grouped by project and project tag. This reporting is in beta and uses the header `analytics-usage-cost-2026-08-24`. The files differ, and the engineer wants to know why.

**Step 1: accept that a difference is possible.** The first export looked complete. Its rows added up, and its `data_refreshed_at` timestamp was in December. Neither sign proves completeness, because the API's data freshness rules let usage and cost change later and no fixed date closes a month.

**Step 2: compare the organization's total.** If the total differs between exports, usage and cost changed. If the total is identical while one project fell and another rose, a move between projects fits the evidence. Some usage from before December 15, 2026 (UTC) can change projects, November falls in that period, and a move never alters the total.

**Step 3: line up rows correctly.** A naive comparison assumes one row per project, but several rows are normal. The engineer sorts the repeats by ID and tag value:

- One project has many rows with the same ID and value. Setting `time_bucket_width` or grouping by another dimension causes this, with a row per period or combination.
- Another has two rows with one ID and two values. Its tag value was set, changed, or removed within the range, and every value with usage or cost gets a row.
- A third appears under two IDs. It was upgraded, so reports can show both a `claude_proj_` ID and a `chan_` ID.

The engineer then matches rows on ID, tag value, and period before computing differences.